**Task, intent and constraints: contents of the opening turn**

The first human turn carries extra weight in a Claude Sonnet 5 coding product that limits how often users must respond. It should state three things: the task, the intent behind it and the relevant constraints. A description that is well specified, clear and accurate from the start can help maximize the model's autonomy and intelligence while minimizing extra token usage after user turns.